A backend engineer built a support bot on Claude Sonnet 4.6 and an internal research tool on Claude Opus 4.6. Users keep asking both about a software library version released in December 2025, and she wants to add a notice stating how current each tool's knowledge is.

One notice covers both. Claude Sonnet 4.6 and Claude Opus 4.6 were each trained on data up until August 2025. That shared date is their knowledge cutoff, the point where training data ends. The December 2025 release came later, so either model may not know about it and may not have accurate information when asked. Her notice can read "Model training data runs through August 2025." Swapping the bot from Claude Sonnet 4.6 to Claude Opus 4.6 would leave that date unchanged.